The `user-profiles` subcommand belongs to the Claude API skill that ships with Claude Code, and it adds code for user profiles, the Claude Platform records that attribute API traffic to end customers. Run `claude update` first. Then open Claude Code in the repository that builds your requests and enter:

```text
/claude-api user-profiles
```

The subcommand edits files after you approve its plan, and it asks before sending API requests to test the changes. Have an engineer review the result. The new code sends no user profile IDs until you turn on the setting named in the final report.